"Which key URL do I give Anthropic?" The question comes from a puzzle publisher's developer, whose crossword-clue checker gets signed tokens from Okta and exchanges them for short-lived Claude API access tokens through Workload Identity Federation. He has been digging through Okta for the address of its public keys.

He can stop digging, because a federation issuer for Okta uses discovery mode to find the JWKS, the set of public keys for Okta's signatures:

```json
{
  "name": "okta-prod",
  "issuer_url": "https://acme.okta.com/oauth2/aus1a2b3c4d5e6f7g8h9",
  "jwks": { "type": "discovery" }
}
```

With `"type": "discovery"`, Anthropic reads Okta's `.well-known/openid-configuration` document, finds the `jwks_uri` advertised in it, and fetches the JWKS from there. The `issuer_url` must name a custom authorization server (the `default` one included), since Okta publishes no signing keys for tokens from its org authorization server.